A bakery owner has started handing browser chores to an assistant and now catches herself typing three sentences to request a one-word fix on her menu page. She also wants to choose between two logo drafts and to get comfortable with a new scheduling tool.

She should do all three herself. Claude in Chrome, the browser extension for paid plan users on Chrome, is not suited to every browser activity. One-time tasks that are faster to do than to explain, such as single clicks, simple copy-paste and quick edits, are better handled by the user; the menu typo is one. Highly subjective decisions requiring nuanced judgment, like the logo choice, also stay with her. So do tasks where the point is learning through doing, such as exploring new tools or understanding workflows.